**Q: Am I right that the small-edits preference in the commercial-legal plugin's nda-review skill is partly about how the client sees the reviewer, and not only about the counterparty?**

Yes. Alongside its points about negotiation, the nda-review skill in Anthropic's claude-for-legal repository makes an argument about client trust. A surgical redline is one that changes only specific words, phrases or subclauses, and the skill says a client who receives one "trusts that you read carefully." A client handed a wholesale replacement, it says, "wonders whether you read at all." The skill places this reasoning directly after its rule of thumb for sizing edits, "When in doubt, smaller."